An ingestion pipeline that uploads documents for Claude every day and neither deletes them nor gives them an expiry keeps adding to its stored total, because such files persist. That total is capped at 1 TB for the whole organization. Separately, any one document above 500 MB exceeds the per-file maximum. Both ceilings, along with the rule that a file lasts until deletion or until its optional expiry, come from the Claude Files API.